Before spending an afternoon on it, Hana, a product marketer, wants to know what she would actually receive if she handed Claude one blog post and asked for a whole campaign. Claude Academy's worked example on Claude.ai shows one such result. From a post about AI-powered marketing analytics, Claude produced six deliverables:

1. A LinkedIn carousel of 8 slides, as a PowerPoint file
2. A Twitter thread of 10 tweets
3. A sequence of 5 emails moving from problem to solution to evidence to implementation
4. Podcast talking points
5. An infographic outline with a detailed visual specification
6. An interactive HTML showcase with tabbed navigation, displaying all the deliverables

To aim for a similar package, Hana connects Google Drive, lists the formats she wants, and asks for a review artifact plus individual files. The files arrive ready for her review and edits.